**Q: If I ignore the clarifying questions in `/feature-dev`, it just guesses and moves on to the design, doesn't it?**

It does not. In Phase 3 (Clarifying Questions) of Anthropic's Feature Development Plugin, the workflow presents all of its questions in an organized list and waits for your answers before proceeding. The plugin's README marks the phase as critical: "This phase ensures nothing is ambiguous before design begins." Its OAuth example shows a numbered list of five questions, covering the OAuth provider, user data, existing auth, sessions and error handling. Architecture design is Phase 4, which comes after you have answered.